**Administrator's note: voice mode on Claude Team and Enterprise plans**

Voice mode lets members hold spoken, two-way conversations with Claude on mobile, desktop and the web. These points cover what an organization controls and what Anthropic builds in.

**Who can disable it.** An Owner or Primary Owner turns voice mode off in Organization settings > Capabilities. The change reaches further than chat, since it also shuts off voice calls in Claude Code, the beta feature (Pro, Max, Ultra and Team plans) for talking to a coding session. Two speech features are unaffected: dictation and read aloud.

**Managed phones.** The mobile feature depends on a recent build of Claude for iOS or Claude for Android. Members who see an update message normally update and retry, but where the organization manages the app they are directed to the IT team. Users in CarPlay or on a very old version may report a different error.

**Impersonation safeguards.** Members choose among a small set of preset voices, a limit that exists to prevent cloning or impersonation. Voice mode is built to avoid imitating specific people or personalizing voice output, and to create original responses rather than repeat text word for word or copy someone's speech patterns.

**Policy enforcement.** Spoken interactions fall under Anthropic's usage policy in full. Every standard misuse detection and enforcement system stays active during voice conversations.